**Sample inputs for testing a prompt**

"What's 2+2?", "How do I make oatmeal?" and "How far away is the Moon?" are three test questions for a prompt that takes one input, the user's question. Each is later inserted into the prompt template before being sent to Claude. A collection of sample inputs like these is called an evaluation dataset, and building it is the second step of the prompt eval workflow described in the Claude Academy course on Claude with Amazon Bedrock.